To forecast spending on cached tokens, look up the rate for the specific Claude model first. On Claude Sonnet 5.6, 5% of a $2 base gives $0.10 per million tokens, and Sonnet 5.5, Opus 5.5 and Opus 5.6 also use 5%. Fable 5.1, Fable 5.2, Mythos 5.1 and Mythos 5.2 use 2.5%, while a model such as Claude Sonnet 4.6 uses 10%. These shares of base input price are the prompt caching read rates.